Strict tools, those defined with `strict: true`, are capped at 256 in each Claude API request. No other explicit schema complexity limit exists for structured outputs, although internal limits on compiled schema size apply as well, and some rules and limits differ on Claude 5.5 and earlier models. The API compiles JSON schemas, and more complex ones take longer, so complexity limits are there to protect against excessive compilation times.